**Can a Java interceptor tell which API version a request is using?**

As far as I remember, interceptors in the Claude Java SDK never see the default `anthropic-version` header. I tried to log it once and it wasn't on the request. Is that still how it works?

**Answer:** Your memory matches v2, where the backend added the default `anthropic-version` header after the interceptors had run. The release for API version `2026-10-21` changes the order: the client adds the default header first and then runs the interceptors, so the header is visible to them. This has a side effect for interceptors that set their own version. `putHeader` now adds a second value beside the default, so those interceptors should call `replaceHeaders`.